**Who wrote the founding document for the MCP Inspector V2 group, and when did it take effect?**

The initial charter of the Inspector V2 Working Group was adopted on 2026-04-11. Its author was Cliff Hall, a Co-Lead of the group, and the recorded reason for adopting it was SEP-2149 compliance. Hall, of Futurescale, is one of three WG Leads, along with Ola Hungerford of Nordstrom and Bob Dickinson of TeamSpark.ai. The group belongs to the Model Context Protocol community, and its charter describes the work of building Inspector V2, a web-based MCP inspector redesigned from the ground up, with a shared Inspector Core reused across Web, CLI and TUI implementations.